On Monday morning a product designer finds that her onboarding screens look the way they did two weeks ago. The project still exists under the same name, but its files are older ones. She asks her administrator what happened.

A rollback would explain it, and the Compliance API activity feed records those. `design_project_version_restored` means that a Claude Design project's working tree, the set of files it currently holds, was rolled back to a previously saved version. The current files are replaced with that version's files.

```
GET /v1/compliance/activities?activity_types[]=design_project_version_restored
```

The administrator looks for results whose `design_project_id` (a value like "design_proj_01HX...") matches the designer's project, since that field identifies the project that was restored. The `actor` and the optional `created_at` on the matching activity supply the who and when.